Claude Enterprise audit logs identify chats and projects by their unique identifiers only. The title and the content of a chat or project are not available for export in audit logs. A separate mechanism, data exports, covers what was said in conversations: Primary Owners can export chat inputs and outputs that way. An audit log can therefore show that a project was created without revealing what it contains.